**Using the system prompt to request progress updates**

The system prompt is one place where a developer can ask Claude for progress updates, the short notes it writes between tool calls. Supported models such as Claude Opus 5.5 and Claude Fable 5.2 write fewer updates at higher effort and in long tool chains, and a system prompt request is a way to get them. Showing the text also depends on the `display` value, because the default, `"omitted"`, leaves update blocks empty. With `display: "updates"` and the `thinking-display-updates-2026-08-18` beta on Claude Platform, every `thinking` block that has text is a progress update.